**Q: I need NCBI data, and none of the dedicated Claude Science skills seem to match. What's the fallback?**

Use the `biopython` toolkit skill, which works through Bio.Entrez. In Claude Science it covers all NCBI Entrez databases: PubMed, Gene, Nucleotide, Protein, SRA, Taxonomy, Assembly and BioProject.

Anthropic's product guide positions it for anything that lives behind NCBI E-utilities and isn't covered by a more specific skill. A gene lookup by symbol or ID, for example, has its own skill, `gene-database`, which queries NCBI Gene / Datasets. When no such dedicated skill fits an NCBI request, `biopython` is the one meant to handle it.